**Q: Only I can use my connectors with Claude Tag, so the answers it pulls from them are private to me too, aren't they?**

They are not. Access to the connectors and visibility of the posts are separate matters in the Claude Tag beta feature that Anthropic announced on September 24, 2026. Nobody else can use your own connectors, such as your calendar, drive, or CRM accounts, but anything Claude posts in the Slack channel is visible to everyone in that channel. You do control how results are checked: you can review each response before it posts, or use auto mode, which holds anything its sensitive-content check flags for your review.